Prima facie evidence and pretext evidence should be kept apart in a claim chart for Title VII disparate treatment, according to the claim-chart skill's element templates in Anthropic's claude-for-legal repository. The two belong to different stages. Once the prima facie elements are in place, the defendant must articulate a legitimate nondiscriminatory reason, and after that the plaintiff carries the burden again to show pretext. This sequence is the burden-shifting framework named for *McDonnell Douglas Corp. v. Green*.